**Q: I assumed that an older MCP client would simply break on a tool that uses `x-mcp-header`. Is that right?**

No, it keeps functioning. `x-mcp-header` is the schema annotation from SEP-2243 (the Model Context Protocol proposal on Streamable HTTP headers, created 2026-02-04, status Final) that marks a tool parameter to be mirrored into an HTTP header, so that load balancers and proxies can act on it without parsing the JSON-RPC body.

What an older client without support loses is the header-based routing benefit. That matters if your server depends on such routing, for example sending traffic by region name. Clients that implement the MCP version containing this specification MUST support the annotation, so the gap applies to older clients.